An automated dependency update lands in a fintech startup's infrastructure repository. The plan step passes without errors, yet it proposes destroying and recreating Claude-related resources that nobody touched.

The update bumped Anthropic's Terraform provider. The release announced on December 15, 2026 included breaking changes in which some arguments and attributes became objects. The change shows up in two ways:

- Setting one of them as a string stops `terraform plan`.
- Comparing one of them with a string gives no error, and it can make Terraform change, destroy, or create resources.

The startup hit the second, silent case. Before applying, the engineer should search the configuration for string comparisons against provider attributes and check them against the provider's changelog, which has the full list and the steps: https://github.com/anthropics/terraform-provider-anthropic/blob/main/CHANGELOG.md